**How do I get my organization's Security posture score from the Compliance API?**

There is no score to fetch. The response from `GET /v1/compliance/organizations/{organization_id}/security_posture` lists security controls, each with a `status` and a `rating`, and it carries no score and no counts, neither overall nor per group. You do the counting yourself.

To reproduce the summary line on the Security posture page, compute two numbers. Controls that passed are the entries whose `rating` is `passed`. The total is every entry rated `passed`, `failed`, or `not_attested`, minus those whose `status` is `attestation_not_enabled`. Entries rated `descriptive` belong in neither number. In Python, with the parsed response in `body`:

```python
controls = body["controls"]
passed = sum(c["rating"] == "passed" for c in controls)
total = sum(
    c["rating"] in ("passed", "failed", "not_attested")
    and c["status"] != "attestation_not_enabled"
    for c in controls
)
```